**Q: One colleague says Claude Haiku 4.5 knows things up to February 2025, another says July 2025. Who's right?**

Each of them is quoting a real date, but for a different measure. Claude Haiku 4.5 has a reliable knowledge cutoff of February 2025 and a training data cutoff of July 2025.

The reliable knowledge cutoff is the date through which a model's knowledge is most extensive and reliable. When the question is how far you can lean on what Claude Haiku 4.5 knows, February 2025 is the date to use, even though the training data cutoff falls five months later. For comparison, Claude Haiku 5.5, the current Haiku model, has a reliable knowledge cutoff of June 2026.